# Briefing: What the riv2025-long-horizon-coding-agent-demo Repository Contains

**Status and terms.** `anthropics/riv2025-long-horizon-coding-agent-demo` is Anthropic's Long-Horizon Coding Agent Demo, an autonomous system that turns GitHub issues into full-stack applications. It carries the Apache 2.0 license. Built for the AWS re:Invent 2025 demo, it is archived: no updates, bug fixes or security patches will be made, and issues and pull requests will not be reviewed. The README asks anyone adapting it to treat it as a starting point rather than a production-ready template, and to review the IAM policies, the agent's command allowlist and the test-verification gates against their own threat model before deploying to an account with real workloads or data.

**Python code.** Two files sit at the top level. `bedrock_entrypoint.py` is the main orchestrator, responsible for cloning the repo and starting the agent. `claude_code.py` manages the agent session as a wrapper around the Claude SDK. Under `src/`, `cloudwatch_metrics.py` covers heartbeat and metrics, `github_integration.py` covers GitHub API operations, and `git_operations.py` covers commit and push logic.

**Automation.** The `.github/workflows/` directory has `issue-poller.yml` to look for approved issues, `agent-builder.yml` to invoke AWS Bedrock AgentCore, and `deploy-preview.yml` to put the built app on CloudFront.

**Supporting material.** A scaffold using React, Vite and Tailwind lives in `frontend-scaffold-template/`. The `infrastructure/` directory is a CDK stack spanning ECR, S3, CloudFront and IAM. UI design guidance is in `prompts/FRONTEND_AESTHETICS_GUIDE.md`, and every management command is in the `Makefile`.